Amazon Bedrock's InvokeModel API takes Claude beta names from the JSON request body and does not read them from a header. The field is `anthropic_beta`, an array holding one beta name per element, so two betas are two strings. This differs from Claude in Amazon Bedrock's `bedrock-mantle` endpoints, which use the `anthropic-beta` header. Not every platform accepts every beta.

```json
{
  "anthropic_beta": [
    "thinking-binding-controls-2026-08-01",
    "compact-2026-09-04"
  ]
}
```